**Ruby SDK exception classes for the Claude API**

The Claude API Ruby SDK defines these classes under `Anthropic::Errors::*`:

| Class | Raised for |
|---|---|
| `BadRequestError` | HTTP 400 |
| `AuthenticationError` | HTTP 401 |
| `PermissionDeniedError` | HTTP 403 |
| `NotFoundError` | HTTP 404 |
| `UnprocessableEntityError` | HTTP 422 |
| `RateLimitError` | HTTP 429 |
| `InternalServerError` | HTTP 500 and above |
| `APIConnectionError` | network failure |

Its base classes are `APIStatusError` and `APIError`.